Marta leads a platform team and wants rejected requests routed to whichever engineer owns the feature involved. HTTP status alone does not help, because so many failures are 400s.

The beta Claude Messages API reports a specific code in `error.details.error_code`, and its HTTP 400 codes include three groups she can route on:

- Compaction: `compaction_block_ambiguous`, `compaction_block_misplaced`, `compaction_content_mismatch`, `compaction_incomplete_turn`, `compaction_nothing_to_summarize`, `compaction_signature_invalid`, `compaction_too_many_tool_references`, `compaction_tool_changes_mismatch`
- Threads: `thread_already_continued`, `thread_continue_in_flight`, `thread_fingerprint_mismatch`, `thread_unsupported_request`
- Tools: `available_tools_limit_exceeded`, `tool_name_conflict`, `tool_reference_unresolved`

These groups are not the whole set of 400 codes, so her rules need a default owner. A shared prefix also does not imply status 400: `thread_not_found` is a 404 and `compaction_unavailable` is a 529. On streaming calls, these statuses apply only when the request is rejected before the stream starts.